**Specification: A Shell Helper for Raw Calls to Claude on Agent Platform**

This note defines a small Bash helper that wraps cURL for Claude Models on Google Cloud (Google managed). No SDK is involved, so the helper must shape each request correctly on its own.

*Requirement 1: the model goes in the address.* The helper accepts a model ID, such as `claude-sonnet-5-6` for Claude Sonnet 5.6, and uses it in the Agent Platform endpoint URL. It strips any `model` key from the JSON body.

*Requirement 2: the version goes in the body.* The helper writes `anthropic_version` into the JSON and sends no version header. Two values are valid, `vertex-2023-10-16` and API version `2026-10-21`, and the caller may pick either.

*Requirement 3: the suffix follows the mode.* A normal call targets a URL ending in `:rawPredict`. When the caller wants a streamed response, the URL ends in `:streamRawPredict`.

*Requirement 4: the token comes from gcloud.* The helper runs `gcloud auth print-access-token`. That command draws on the gcloud CLI's own login, so the usage text tells people to run `gcloud auth login` or `gcloud init` beforehand.

A body that meets the first two requirements looks like this:

```json
{
  "anthropic_version": "vertex-2023-10-16",
  "max_tokens": 1024,
  "messages": [
    {"role": "user", "content": "Hey Claude!"}
  ]
}
```

*Out of scope.* The helper does no other rewriting of the payload. Apart from where the model and the version live, which are the two main differences, a request to this offering is nearly identical to a Messages API request.